Redirect URIs for a customer's own Entra app serving the Claude Office add-in come as a pair, and both must be added:

```
brk-multihub://pivot.claude.ai
https://pivot.claude.ai/msal-redirect.html
```

The admin adds them under Authentication → Add a platform → Single-page application. The claude-for-msft-365-install plugin specifies that both belong under the SPA (single-page application) platform, not under Web and not under Mobile/desktop.